**Reusing, steering, and scheduling an agent**

Three needs can arise once an agent works: using the same setup again, redirecting the agent mid-task, and repeating its work on a timetable. Claude Managed Agents, in beta on Claude Platform, has a feature for each. To reuse a model, system prompt, and tool setup with versions, a developer defines an agent configuration. Guiding an agent while it is running goes through the session event stream, which carries messages between the application and the agent. For recurring runs on a cron schedule, the feature is scheduled deployments.